Ravi, a data scientist at an energy company, can adjust how hard one model works but finds no such setting on the model his company's gateway exposes as `analytics-main`. He reports it to his administrator.

The company runs Claude Desktop on third-party (3P), and `analytics-main` is a gateway routing alias that Claude Desktop can't identify. The fix is the `behavesAs` field of an entry in `inferenceModels`, the key that lists the picker's models. The administrator writes the entry as an object, keeps the alias in `name`, and sets `behavesAs` to name the Claude model behind it. The picker then shows that model's **Effort** control.

The field also affects context size. When sessions reach the model through an LLM gateway, an unrecognized ID with `behavesAs` and without `supports1m` assumes the context window of the model that `behavesAs` names. Without either field, the assumed window is 200K tokens.